**Q: I made my first call with Claude's browser use tool. The response describes a navigation, but no page opened anywhere. Is something broken?**

No, that response is the expected first step. With the browser use tool on the Claude API (`browser_toolset_20260801`), Claude never operates a browser. It emits member tool calls, which are requests for individual operations such as `navigate` or `read_page`. The page opens only when your executor, the part of your application that drives the browser, carries out the call. You then send the results in a new request, Claude reads them and may ask for more, and the cycle repeats until its reply is text for the user. Nothing runs on Anthropic's side, so both the browser and the loop are yours to supply.